Before a colleague adds a market data tool to Claude, a developer on a small investing team wants to know which outside server it will talk to. She opens the Claude marketplace page for the Equibles plugin, a plugin for stock research on live market data, and reads the list headed "What's included." One item there is a connector named Equibles, and the page states that it "Connects to mcp.equibles.com". That hostname is the answer she writes in her notes: `mcp.equibles.com`. The other item in the list is a skill named `equibles`, whose description refers to Equibles MCP tool calls and holds rules for how Equibles answers are put together. So the plugin bundles two pieces, the connector that points at `mcp.equibles.com` and the skill that accompanies it.